**Sometimes Claude checks a mid-sized calculation in the sandbox and sometimes it just answers. How do I tip it toward executing?**

Say so in the prompt. With the code execution tool in a Claude API request, a supported model such as `claude-opus-5-6` decides for itself whether code would help, and borderline tasks can go either way. An explicit instruction to "run," "compute," or "execute" leads it to run code, and a phrase like "run code to verify this" works well. In the Python SDK:

```python
import anthropic

client = anthropic.Anthropic()

response = client.messages.create(
    model="claude-opus-5-6",
    max_tokens=4096,
    messages=[
        {
            "role": "user",
            "content": "I got 1,081 for 47 times 23. Run code to verify this.",
        }
    ],
    tools=[{"type": "code_execution_20250825", "name": "code_execution"}],
)
```

Without that last sentence, simple arithmetic is something the model answers directly.